**Why a shared skill in Claude Enterprise may never have been scanned**

A skill or plugin that a colleague uploaded for themselves and then shared can reach you without a security scan, if your Claude Enterprise organization uses custom roles. Sharing doesn't close the gap, because scanning of a member's own uploads and edits depends on that member's roles. If every custom role the uploader holds lacks the **Skill and plugin security scanning** capability, the upload goes unscanned for the uploader and for recipients alike. Having the capability turned on in any single role the uploader holds is enough for those uploads and edits to be scanned.